# How to Accept Logins from Several Organizations in Claude Desktop on Windows

Administrators on Team or Enterprise plans can use the `forceLoginOrgUUID` policy key to require that a Claude Desktop login belongs to a specific organization. With one UUID, that organization is also pre-selected at login. With a list, any listed organization is accepted and none is pre-selected. Either way, login fails for an account outside the listed organizations. These steps set a list on Windows.

1. **Write the list as JSON.** Put the organization UUIDs in a JSON array, for example `["<uuid-1>","<uuid-2>"]`. The whole array is saved as one string value.

2. **Create the registry value as a plain string.** The type must be REG_SZ, with the JSON text as its data. Don't pick the multi-string type, REG_MULTI_SZ, even though you are storing several UUIDs.

```powershell
New-Item -Path "HKLM:\SOFTWARE\Policies\Claude" -Force
New-ItemProperty -Path 'HKLM:\SOFTWARE\Policies\Claude' -Name forceLoginOrgUUID -PropertyType String -Value '["<uuid-1>","<uuid-2>"]' -Force
```

   The first line creates the machine-wide policy location, so run it only when that location doesn't exist yet. The second line writes the value.

3. **Quit and reopen Claude Desktop.** The app reads `forceLoginOrgUUID` when it launches, so every change to the key needs a restart of the app.

4. **Confirm the result.** Open Help > Troubleshooting > Generate Diagnostic Report to see the value that Claude Desktop read, and compare it with the array you wrote.